**I'm new to this. How do I tell Claude what my app's moderation rules are?**

Put them in the prompt. Claude has to interpret your application's moderation requirements correctly, so the prompt should state the task, show the message and list your unsafe categories. Anthropic's Python example does this in a function called `moderate_message`, which opens like this:

```python
def moderate_message(message, unsafe_categories):
    unsafe_category_str = "\n".join(unsafe_categories)

    assessment_prompt = f"""
    Determine whether the following message warrants moderation,
    based on the unsafe categories outlined below.

    Message:
    <message>{message}</message>

    Unsafe Categories:
    <categories>
    {unsafe_category_str}
    </categories>
    """
```

The user's text sits inside `<message>` tags. The categories, such as "Hate" or "Self-Harm", are joined one per line and placed inside `<categories>` tags. The full prompt then continues with instructions for a JSON response format.